**Q: Why should a law school clinic bother keeping a log of client contacts?**

The /client-comms-log skill, part of the legal-clinic plugin in Anthropic's anthropics/claude-for-legal repository, gives four reasons. The first is malpractice defense: a dated record answers a client's claim that something was never communicated. The second is continuity at handoff, so the student who inherits a case next semester can read what was already said. Supervision visibility is the third, because a log exposes patterns that a student might not flag. The fourth is file retention, since the skill says law school clinics have obligations to maintain complete client files and communication history belongs in them.